Inspecting, summarizing and troubleshooting journeys, campaigns, offers and channel configurations in Adobe Journey Optimizer (AJO) can be done directly from Claude. Someone who wants a summary of a campaign, or who needs to troubleshoot a journey, can do that work within Claude itself. The plugin that provides this appears in the Claude marketplace on claude.com under the name Adobe Journey Optimizer, and its listing notes the beta status of the AJO MCP server.